A defect has turned up, and a warehouse supervisor wants to know how much stock to hold back. Some of the parts have no batch recorded, and a smaller hold would look better on the report. The Claude for Manufacturing plugin's shared guidance, `shared/absent-is-not-zero.md`, rules that out: "Never narrow scope to make a number look better." Traceability is the record linking parts to their lot and the operations they went through. When it is incomplete, with no lot recorded or no operation stamped, Anthropic's file says the suspect scope gets wider, not narrower. The skill's output is also told to say why the scope had to widen, so the supervisor sees that the larger suspect quantity comes from the missing lot record.